The operations lead at a bike-rental company expects a message in her inbox whenever one of the booking agents' sessions gets flagged. On their self-hosted Managed Agents server she clicks **Run check**, sees a flagged session, and receives nothing. She suspects the mail server.

The silence may be correct. Risk detection emails about flagged sessions only when a daily check finds new high-risk ones. All three conditions matter: the check is the daily one, the sessions are new findings, and they are high-risk. Her manual check doesn't meet the first condition.

Other situations also produce no message. A check that fails sends no email, and neither does a check that reaches the daily spend limit. If a server restart fails a daily check, the email waits for the next daily check. She should rule these cases out before treating the missing email as a delivery fault.